Company-wide rules in Google Cloud get in the way when a developer of a solar-panel sizing assistant tries to let Anthropic use the firm's key. The Claude Console shows **Connection failed** for the customer-managed encryption key (CMEK) in Google Cloud KMS.

One known cause is domain restricted sharing, a Google Cloud organization policy that blocks the grant to Anthropic's service account. Verification keeps failing until an exception is added. To check the grant on the key, he runs:

```bash
gcloud kms keys get-iam-policy <your-key-name> \
  --project=<your-project-id> \
  --location=<region> \
  --keyring=<your-keyring-name>
```

When the organization policy turns out to be the blocker, he asks the Google Cloud administrators to add the exception, then clicks **Verify** again.